**Q: One column in my Claude app eval is zero from top to bottom, and it logically can't be. Where do I start debugging, and may I share the results with a footnote meanwhile?**

Hold the results. A zero in a column that should never be zero is a bug in your eval runner, not a finding, so don't present that output. Three suspects cover the usual cases. Look for a field-name mismatch, where the runner reads a key that differs from the one actually written. Look for a lookup that failed silently. Then look for a default value that papered over an exception. After the fix, make the runner raise an error whenever a successful case lacks a required field, so the next fault is visible at once.